**Decision guide: collaborators, comments and ownership in the Zoom Clips API**

Six Zoom Clips API operations deal with the people and discussion around clips. They appear in the Clips reference of the partner-built Zoom plugin for Claude, where each has a method, a path and an operation ID. Choose by what you need to do.

**You need to see who collaborates on a clip.** Call `GET /clips/{clipId}/collaborators`. Its operation ID is `GetClipCollaborators`, and it sits under the Clips tag.

**You need to take a collaborator off a clip.** Keep the same path and change the method: `DELETE /clips/{clipId}/collaborators`, known as `DeleteCollaborator`, removes the collaborator from the clip.

**You need to read the discussion on a clip.** `GET /clips/{clipId}/comments` lists the clip's comments under the ID `Listclipcomments`.

**You need to remove a comment.** Use `DELETE /clips/{clipId}/comments/{commentId}`, ID `Deleteacomment`. The path requires both the clip's ID and the comment's ID.

**You need to change who owns clips.** Ownership is handled by the Transfer tag, apart from the collaborator endpoints. `POST /clips/transfers`, ID `Transferclipsowner`, transfers the owner of clips, and its path contains no `{clipId}`.

**You need to know how a transfer is going.** `GET /clips/transfers/{taskId}`, ID `Transfertaskstatuscheck`, checks the status of a transfer task by its task ID.